A Claude Code mod can reach three kinds of recipients with a plain-text message, and each is addressed differently. A subagent or agent team teammate is identified by `{ agentId }`, where the id comes from `$.agent.list()`. Another session of yours is identified by `{ sessionId }`. A reply goes to the string address from which the incoming message arrived. Whichever form applies becomes the `to` field of `$.session.send({ to, text })`, whose delivery matches what the SendMessage tool does.